**File IDs in the self-hosted Files API**

A file ID identifies an image or document that a client uploaded through the Files API, which is in preview on self-hosted Claude Managed Agents. Any message can reference the ID inside an `image` or `document` block, and the server then includes that file in the session's model requests. One upload serves many messages and many sessions. Requests that upload or use a file must carry the `self-hosted-files-2026-12-09` beta, or the server answers with a `400` error.